Before putting a Claude sign-in in front of real users, a developer should know that it might not be suitable for production and that nothing about its endpoints, parameters or behavior is fixed yet. Those caveats come from its status: Sign in with Claude is prerelease software, classified as a Beta Service. Use of it falls under the Service Specific Terms together with the agreement the customer holds with Anthropic, such as the Commercial Terms of Service.